Hannah's company expects to change its dashboard vendor, and she doesn't want to rewrite her team's triage instructions when that happens. Anthropic's oncall-kit avoids naming vendors in its skills. During setup, the `oncall-setup` skill has Claude classify each connection into one of seven capability slots:

- `metrics`: dashboards and time-series
- `logs`: the searchable log store
- `pager`: paging and incident history
- `code`: the repo host, with PRs, diffs, CODEOWNERS and deploy history
- `alert-channels`: Slack channels where alerts and incident chatter land
- `incidents`: where incident records live
- `deploys`: the deploy or release feed, if separate from `code`

One generated file, `STACK.md`, maps each slot to the connected tool. According to the kit's README, swapping Datadog for Grafana changes no skill.